**True or false: reading repository access in Claude Tag**

These statements concern Get Bundle Repositories in the Claude Tag API, which is in beta and available only to Claude Enterprise organizations. A Bundle has a write access list and a read-only list.

**1. The two lists need two requests, each with paging.** False. One response holds both lists, unpaginated.

**2. Entries come back in the order they were added.** False. Each list is sorted by Unicode code point, ignoring case.

**3. Two reads can differ although nobody edited the Bundle.** True. Entries reflect GitHub's names at request time, so renaming a repository or a GitHub organization changes them.

**4. An empty write access list means the Bundle can't hold write access.** False. The read omits access to a personal account's repositories, and access through a GitHub Enterprise host that uses a port other than 443 or is set up twice. Either can be write access.

**5. Access to a disconnected GitHub organization is gone for good.** False. The read leaves it out, but it can work and be listed again if the connection comes back. The same holds for a repository that the GitHub App stopped reaching, if that repository comes back. Unlisted access is changed in claude.ai, with one exception: adding `owner/*` drops access to the repositories that the GitHub App stopped reaching in that GitHub organization.

**6. A read-only grant in one Bundle restricts what another Bundle allows.** False. If any of a session's Bundles grants write access to a repository, the session can write to it.

**7. Bundles that Claude Tag manages take part in that rule.** True. A channel's own Bundle is one example.